A backend developer wants Claude Code to keep reworking her cache layer for a bounded number of rounds, and on another day to keep adding tests until it says they are done. She needs to know what to type.

With the Ralph Loop plugin from anthropics/claude-plugins-official, the command is `/ralph-loop <PROMPT> [OPTIONS]`. It starts a Ralph loop, in which the same prompt is fed to Claude repeatedly, in the current Claude Code session. It takes two options: `--max-iterations <n>` sets the maximum number of iterations before auto-stop, and `--completion-promise <text>` sets the promise phrase that signals completion. Her two jobs match the plugin's usage examples:

```
/ralph-loop "Refactor the cache layer" --max-iterations 20
/ralph-loop "Add tests" --completion-promise "TESTS COMPLETE"
```

The first has a cap of 20 iterations, and the second ends when the promise phrase is detected.